**I used the `anthropic` crate a while back and remember it being a hobby project by someone outside the company. Can I bump it to 0.1.0 and expect my code to compile?**

Don't count on it. Your memory is right about the early releases: versions 0.0.9 and below of the `anthropic` Rust crate were a community-built SDK by Abdelhamid Bakhta (@AbdelStark). Bakhta passed the crate name on to Anthropic, and from version 0.1.0 on the crate is the Anthropic SDK for Rust, developed and maintained by Anthropic. The Anthropic-maintained crate has a different API from the 0.0.x versions, so treat the move as a port to a new library that shares the name. The new SDK is also in public beta and may have further breaking changes.